**I'm new to the Coinbase plugin for Claude and my request might touch a couple of different Coinbase products. Should I start with the skill that's just called coinbase?**

Yes. In the Coinbase plugin from the Claude marketplace, the `coinbase` skill is the stated starting point for three situations: Coinbase setup, product selection, and requests that could use more than one product. Your case is the third. The skill's job is to find the right Coinbase product and load its workflows. Connections are handled by product-specific skills. The plugin's other included skill, `coinbase-mcp`, connects the hosted Coinbase MCP through native OAuth and verifies access.